**Q: Hi all! I'm pretty new to this and keep hopping between random pages without really getting anywhere. Does Anthropic have anything that teaches you to build with Claude one step at a time?**

It does. Anthropic's Courses offer step-by-step lessons on building with Claude, and you can find them at https://academy.claude.com/courses. Note the domain when you bookmark it: the Courses are on academy.claude.com, while the Claude Platform documentation is on platform.claude.com.

When a lesson uses a word you don't know, check the Glossary at https://platform.claude.com/docs/en/about-claude/glossary. It covers key terms and concepts for working with Claude and language models.